After bumping dependencies on an internal chat tool, Mei finds that the code which opened a conversation object and pushed messages through it no longer works. The tool was built on `createSession()` from the TypeScript Claude Agent SDK.

That function belonged to the experimental V2 session API, which offered a `send` / `stream` pattern. The V2 API was removed in TypeScript Agent SDK 0.3.142. Its replacement is the `query()` function together with the session options. Continue (`continue: true`) picks up the most recent session in the current directory. Resume takes a specific session ID. Fork starts a new session from a copy of an existing history and leaves the original unchanged.

For a tool that runs one conversation at a time, Mei calls `query()` for every turn and adds `continue: true` to each call after the first:

```typescript
query({
  prompt: "Now refactor it to use JWT",
  options: { continue: true }
})
```